**Building a meter for a filling conversation**

Lucas maintains a long-running tutoring chat and wants a gauge showing how full the conversation is and what takes up the room. He estimates this by counting characters. He also generates a placeholder identifier for every message he sends, only to satisfy the type checker.

Version 0.2.86 of the Claude Agent SDK for TypeScript removed both workarounds. It added the `getContextUsage()` control method, which retrieves a breakdown of context window usage by category. The context window is the amount of content the model can hold at once, and Lucas can draw his gauge from the returned categories.

That release also made `session_id` optional in the `SDKUserMessage` type. Callers no longer need to provide a session ID when sending user messages, because the SDK assigns one automatically.